**I assumed GitLab must have needed machine learning specialists for all the work on its Claude-powered features. Was that the case?**

It wasn't, according to GitLab Principal Engineer Jessie Young. In Anthropic's customer story on GitLab, Young said, "The tooling Anthropic provides us is approachable for somebody who doesn't have a machine learning background." Young also gave a sense of the scale: "Anthropic's developer tools and docs enable us to have dozens of people with more traditional software engineering backgrounds work on AI features." The story credits those developer tools with enabling GitLab's team to build AI-powered features efficiently.